**My Agent SDK workshop breakout prints every tool call. How do I quiet it down? Also, what stops the agent from looping forever?**

Two settings in the breakout's Python `config.py` cover this in the Agent SDK workshop (anthropics/agent-sdk-workshop). `VERBOSITY` defaults to `"verbose"`, which shows tool calls, and that explains the output you're seeing. Setting it to `"normal"` hides them.

`MAX_TURNS` is the safety cap on the agentic loop, and its default is `30`.

```python
VERBOSITY = "normal"  # default "verbose" shows tool calls
MAX_TURNS = 30        # default safety cap
```

Switch `VERBOSITY` back to `"verbose"` whenever you want to watch which tools the agent calls.